Handling content in Dropbox DocSend from Claude is covered by six tools. Two concern uploads: `upload_file_to_space` and `request_space_upload`. Moving and renaming content are covered by `move_space_content` and `rename_space_content`, while listing and reading are covered by `list_space_content` and `read_document`. All of them are part of the DocSend connector listed in the Claude marketplace.